**The 6-year Activity Feed retention period**

Six years is how long data remains in the Activity Feed. That period does not come from Anthropic's Legacy ZDR (legacy zero data retention) or HIPAA arrangements. It comes from a separate retention model that governs the data reachable through the interface the feed belongs to, which is Anthropic's Compliance API. Other content available through that API, such as claude.ai chats, has its own retention rules.